**Q: I've seen reports where the scrap count and the dollar amount beside it clearly don't belong together. How does the daily-production-report skill in Claude for Manufacturing guard against that?**

It requires every quantity in the priced-losses table to be printed from the figures block, the computed set of figures for the run, and never typed from memory of it. The scrap count beside a part's dollar figure must be the same number that the dollar figure was multiplied from. The skill gives an example of the failure: a table that says 155 units against a figure computed from 62 "has been typed, not printed." Claude is told to build the table from the block according to the plugin's shared `computed-figures.md` file.